**Running Claude Managed Agents on your own Kubernetes cluster or Compose stack**

A team that wants to run the Claude Managed Agents server itself, either on Kubernetes or with Docker Compose, is looking for self-hosted Claude Managed Agents. Getting it starts with a request, and the people to ask are the team's Anthropic account team. Those two platforms are the deployment options, and the steps for preparing an upgrade differ between them.